AI Fluency for Small Businesses, a course on Claude Academy, includes guidance on AI use policies. That guidance sits alongside the course's material on the 4D Framework, its loops, and their application to research, business data and everyday workflows. AI use policies are also among the subjects that the 7 questions of the course's final quiz revisit.